Jonas, a freelance developer, spent an afternoon rerunning the test suite for his Claude Code plugin and then found he had used up more of his plan than expected. He had assumed the tests were free local checks.

They aren't. With `claude plugin eval` (Claude Code v2.1.269 or later), the eval runs, the judge-scored graders in which a second model judges a reply, and the setup command `claude plugin eval init` are all real model calls. They use the same authentication and model provider as his normal Claude Code sessions, so they count against his plan's usage limits, or against the API bill for someone who pays that way.

The command does report a cost, such as `$0.61` in the `COST` column of its summary. Jonas should read that figure as a list-price estimate of those model calls.